Once an agent has stopped working on its rubric-graded outcome and the Claude Managed Agents (beta) session is idle, the client still has to pull out the finished files from `/mnt/session/outputs/` (absent on self-hosted sandboxes). It does so by passing the session's ID as a scope, written `scope_id=session.id`, to the Files API. A header is easy to overlook at this step: for `scope_id`, the `files.list` method requires `managed-agents-2026-04-01`.